To confirm that Claude Code (2.1.336 or later) picked up `hooks` or `statusLine` from the Enterprise Admin Console JSON, a developer starts Claude Code again and first notes whether a settings error appears. That error is what reveals hooks that Claude Code couldn't read, since unreadable hooks are still listed as taken. The list itself comes from the `/status` command, in its **Managed settings (remote)** row.